# Plugin or plain prompt: two ways to start a PRD in Claude Cowork

Claude Cowork offers two routes to a PRD (product requirements document). Both interview the product manager before drafting.

**Use the Product Management plugin when you can add it.** It ships with `/write-spec` and other spec-writing skills as a starting point. `/write-spec` questions the product manager about a problem statement and drafts a structured PRD with sections. The plugin reaches beyond specs as well: it includes skills to synthesize research, run competitive analysis and keep the roadmap honest, which makes it a fit for someone whose work covers those tasks too.

**Use a plain prompt when the plugin is not available.** In some organizations an admin manages plugins, and the Product Management plugin may not be offered yet. That does not block the work, because the plugin is optional for this task. A prompt like the following works without it:

```
Write a PRD for the saved-views problem. Interview me first about the problem, who hits it, the constraints, and how we'd measure success. Then draft it in prd-template.docx, call out the goals and non-goals, match the depth of PRD-bulk-export.docx, and flag every open question for design review.
```

In this prompt, `prd-template.docx` stands for the organization's PRD template and `PRD-bulk-export.docx` for a recent PRD whose depth the user likes. Both sit in the folder Cowork has been pointed at. To adapt it, replace the saved-views problem and the two file names with your own.